**Limiting the wait for response headers in the TypeScript Agent SDK**

By default, each API request attempt made by a TypeScript Agent SDK session waits up to 600000 milliseconds for the response headers, whether it comes from the main loop or from a subagent. That wait ends at the headers: a response that has started streaming can run longer without hitting this limit. The setting behind it is the `API_TIMEOUT_MS` environment variable, passed as a string through the `env` option of `query()`.

```typescript
options: {
  env: { ...process.env, API_TIMEOUT_MS: "120000" },
}
```